The plugin-dev toolkit's agent-development skill ends its nine-step workflow for a Claude Code plugin agent with three steps that follow the writing of the agent file. Step seven validates the agent with `scripts/validate-agent.sh`, the script that checks an agent file's structure. Step eight tests the agent's triggering, and the skill specifies that real scenarios be used. Step nine documents the agent in the plugin's README.